# Worked example: fetching plugin files from a sibling organization

A parent organization has two linked Claude Enterprise organizations, Research and Sales. An engineer holds a Compliance Access Key that was created in Research, covers the parent and carries `read:compliance_org_data`. The Compliance API is on. A Sales manager asks her to look at a plugin that misbehaves and, if possible, fix its setup.

**First attempt.** She lists plugins through the Admin API's Plugins API and can't find the one she wants. Parent coverage does not merge results: each call reads one organization, and this key defaults to Research, where it was created.

**Second attempt.** She adds the `organization_id` query parameter with the Sales identifier. Either the UUID or the `org_`-prefixed ID is accepted. The plugin now appears. Connectors API reads (beta) select their organization by the same rule.

**Download.** The plugin lives in a Sales member's personal marketplace. She retrieves a version and downloads its files. Of everything she has done, only this step can reach the Activity Feed, as `claude_plugin_archive_accessed`. That event covers downloads of a plugin's files from a member's personal marketplace, and no other Plugins API read can be recorded. Had she also read Sales connectors, those reads would have recorded nothing.

**The fix.** She lists the plugin's installation settings and spots the value to change, but her key stops here, since it has only the read endpoints. An Enterprise Admin API key with `write:plugins` is needed to:

- create, change or delete a plugin
- change a plugin's installation settings
- change a marketplace's settings

She sends her findings to the administrator who holds that key.